The Gmail API has to be enabled in the organization's Google Cloud project before Claude can open email attachments through Google's Gmail MCP server. This prerequisite applies to Claude Desktop 19.56994.0 or later, deployed on third-party inference, with the Gmail server listed in `managedMcpServers`. Google's guide to its Workspace MCP servers, at https://developers.google.com/workspace/guides/configure-mcp-servers, describes how to enable the API.